**Q: My Claude Enterprise usage report stops partway through the date range. How do I get the rest, and can I save my place to resume later?**

Check `has_more` in the response from the Claude API's `GET /v1/organizations/analytics/usage_report`. When it shows `"has_more": true`, repeat the request with the `next_page` value, an opaque cursor, passed as the `page` parameter. Leave every other parameter unchanged.

Don't count on a saved cursor lasting. It can expire after the underlying data refreshes, which typically happens every 4 hours. The request then returns HTTP 410, and you must restart from the first page. This legacy report requires a Claude Enterprise plan and a `read:analytics` key; new integrations should use `GET /v1/organizations/analytics/usage`.